# Questions and Answers on the Rillet Plugin for Claude

**What is it?**
Rillet is a plugin offered in the Claude marketplace. Its tagline reads "Search, analyze, and act on your Rillet ERP data," where ERP means enterprise resource planning, and it works by connecting Claude to the user's Rillet general ledger.

**Is the data a periodic copy of the books?**
No, according to the listing. It says that Rillet operates on live data instead of synced snapshots, so users see their books in real time.

**Can Claude change records, or only look at them?**
Claude gets write access as well as read access through the Rillet plugin, so it can take action in the books themselves.

**Does a person get to review what Claude enters?**
The listing says that any entry created by Claude can route through Rillet for the user to approve before it posts, with a full audit trail. That statement is worded around entries that Claude creates.

**Which deletion tools does the plugin list?**
Ten tools beginning with `delete` appear on the listing:

- Bills: `delete_a_bill` and `delete_a_bill_payment`
- Customers and vendors: `delete_a_customer` and `delete_a_vendor`
- Contracts and products: `delete_a_contract` and `delete_a_product`
- Charges and usage records: `delete_a_charge` and `delete_a_usage_record`
- Credit memos and reimbursements: `delete_a_credit_memo` and `delete_a_reimbursement`

**Are there tools that neither create nor delete?**
Yes. The listing also shows `amend_a_contract`, used to amend a contract, and `apply_vendor_credit`, used to apply a vendor credit.